The Procedure section in the template of the `/runbook` skill, from Anthropic's Operations plugin, is a series of numbered steps, each with a name. Every step has the same shape:

````markdown
#### Step 1: [Name]
```
[Exact command, action, or instruction]
```
**Expected result:** [What should happen]
**If it fails:** [What to do]
````

A step therefore gives the exact thing to do, the outcome to look for, and the response to a failure.